**Source files of meetingSDKDemo in the Zoom Meeting SDK CMake template**

`meetingSDKDemo` is the executable defined by the CMakeLists.txt template in the partner-built Zoom plugin's Meeting SDK Linux reference (anthropics/knowledge-work-plugins). It combines a main file with five event listeners, covering auth service, meeting service, meeting reminder, participants control and recording control. Four raw data handlers follow, marked "if needed".

```cmake
add_executable(meetingSDKDemo
    ${CMAKE_SOURCE_DIR}/meeting_sdk_demo.cpp
    ${CMAKE_SOURCE_DIR}/AuthServiceEventListener.cpp
    ${CMAKE_SOURCE_DIR}/MeetingServiceEventListener.cpp
    ${CMAKE_SOURCE_DIR}/MeetingReminderEventListener.cpp
    ${CMAKE_SOURCE_DIR}/MeetingParticipantsCtrlEventListener.cpp
    ${CMAKE_SOURCE_DIR}/MeetingRecordingCtrlEventListener.cpp
    # Raw data handlers (if needed)
    ${CMAKE_SOURCE_DIR}/ZoomSDKRenderer.cpp
    ${CMAKE_SOURCE_DIR}/ZoomSDKAudioRawData.cpp
    ${CMAKE_SOURCE_DIR}/ZoomSDKVideoSource.cpp
    ${CMAKE_SOURCE_DIR}/ZoomSDKVirtualAudioMicEvent.cpp
)
```